**My MCP server sits behind OAuth. I was told the Inspector can only handle the first login, so anything after that has to be tested some other way. True?**

That is mistaken. The MCP Inspector's authorization support covers the OAuth flow end to end, and that includes mid-session re-authorization and loopback callbacks. The web, CLI, and TUI clients share one core and the same OAuth state on disk. The OAuth flags belong to the individual clients, not to the `mcp-inspector` launcher, and the clients do not all define the same set of flags. Note where the credentials land: OAuth tokens and client secrets go into the OS keychain when one is available, and otherwise into `~/.mcp-inspector/secrets.json`, which is unencrypted unless you supply a key.